**The word "only" after your organization's name**

One small word in a Claude Platform OAuth app's configuration blocks all linking in the linked billing beta. When the developer's organization name appears followed by "only", no person can link, and attempts end in `access_denied`. The cause is the developer's to correct, not the customer's: on the **Settings** tab, choose **Any Claude user**, then click **Save changes**. The setting in question is **Who can link**.